Python code that joins `summarize(messages[:-k])` to `messages[-k:]` puts a short summary where older turns stood and keeps the recent tail, which changes the conversation that the Claude API's preserved-thinking prefix check compares for replayed `thinking` blocks. The diagnosis header's label for this varies with the amount removed, among `tail_kept`, `compaction_summary` and `unknown`, so the kind and the diff's attribution lines are the steadier evidence. A `prefix_diff.py` line of `messages[i..j] replaced by 1 message(s)` corresponds to kind `blocks_replaced` and the `compaction_summary` break.